# Troubleshooting Claude Code behind a third-party LLM gateway

These entries cover organizations that route Claude Code through their own LLM gateway, a service that forwards model requests to the provider.

## A Cowork session is refused on a managed machine

Look at `allowedProviders` in the MDM policy or managed settings file. When Desktop is signed in to claude.ai, a Cowork session running directly on the user's machine is classed as `"anthropic"`. A list such as `["customEndpoint"]` leaves that value out, so the session is refused. Including `"anthropic"` lets the session through, at the cost of also permitting sessions sent to Anthropic directly.

## Local sessions don't stay on the gateway

Confirm that the managed settings file has both parts: `allowedProviders` set to `["customEndpoint"]`, and the gateway's `ANTHROPIC_BASE_URL` in the `env` block. Then check the version, since Claude Code v2.1.285 or later is required. Once both settings apply, a local session's model requests go to that URL, or Claude Code refuses the session. The setting governs those model requests; cloud sessions, voice dictation audio, version checks and telemetry can still reach Anthropic directly in some cases.

## A Claude Code feature breaks after an update

Claude Code gains capabilities with each release. If the gateway doesn't forward a capability, the corresponding feature breaks. Updating the gateway product falls to your organization, which operates it as its own infrastructure. Anthropic doesn't maintain, audit, or endorse third-party gateway products.

## The gateway routes to a non-Claude model

Anthropic doesn't support routing Claude Code to non-Claude models through any gateway.